**Our job that pulls security posture from the Compliance API sometimes gets a 503 and sometimes a 504. How should the retry logic treat them?**

Handle the two separately on `GET /v1/compliance/organizations/{organization_id}/security_posture`.

For a 503, look at `error_code` inside `error.details`. The value `posture_evaluation_failed` tells you that the evaluation of the organization's controls could not be completed. Read the `Retry-After` header and wait that long before you send the request again. This is the one error on the endpoint that carries an `error_code`, so your handler should not expect the field on other errors.

A 504 means that the evaluation did not finish in time. You can try that request again.